A startup's operations manager hears that some apps can now open inside Claude. Her team uses Asana, Dropbox and Figma, and she needs to know which of the three were ready at launch.

Anthropic's November 10, 2026 rollout of embedded apps in Claude, where a partner's app opens beside the conversation, started with a small group of tools from Claude's directory. That group included Asana, Canva, Carta, Dropbox, monday.com, Smartsheet, Vercel and Webflow. Anthropic said that Figma, Harvey and Shopify were also building integrations.

So the manager's answer is split. Asana and Dropbox were named in the starting group, and her team can connect them from the directory, then open them from a chat or pin them to the sidebar. Figma's integration was described as being built at the time of the announcement.